A podcast directory generates episode blurbs in daily bulk runs. Once a run finishes, the developer copies the blurbs into her own database, and she has no further use for the remote copy. Her habit so far has been to ignore finished runs and let them age out.

She can remove them herself. The runs are message batches, which are groups of Messages API requests handled asynchronously by Claude's Message Batches API. Their request and response data is stored for up to 29 days after creation, but a batch can be deleted at any time after processing:

```
DELETE /v1/messages/batches/{batch_id}
```

Her pipeline becomes: poll until processing has ended, retrieve the results, write them to the database, then call the endpoint with that batch's ID. A batch still in progress needs one extra step, because it has to be canceled first.